Should the presenter's screen go into a video tag or a canvas? Tomás, adding a "present" button to an architecture firm's design-review app, does not want to guess.

The Zoom Video SDK for Web answers at runtime. According to the partner-built Zoom plugin's web reference, before sending or viewing a screen share the app calls `stream.isStartShareScreenWithVideoElement()` on the media stream. A true result means using a video element; otherwise the app uses a canvas element. Sending begins with `stream.startShareScreen()`, given the chosen element, and ends with `stream.stopShareScreen()`.

```javascript
const stream = client.getMediaStream();

if (stream.isStartShareScreenWithVideoElement()) {
  const video = document.getElementById('share-video');
  await stream.startShareScreen(video as unknown as HTMLCanvasElement);
} else {
  const canvas = document.getElementById('share-canvas');
  await stream.startShareScreen(canvas);
}

// Later
await stream.stopShareScreen();
```

The viewing side makes the same check before calling `startShareView()`.